# How Vibecode Chose a Model: A Decision Walkthrough

Vibecode lets people build and publish mobile apps from their phones by describing them to Claude. Anthropic's case study of the company shows its model choice as a chain of decisions running from audience to requirements to evaluation.

**Who is the product for?** Vibecode set out to democratize mobile app development for small business owners, creators, and entrepreneurs by meeting them where they already are. Co-founder Riley Brown observed that most SMB owners run their business on their phone. CEO and co-founder Ansh Nanda said 80% of human attention is on mobile, which made building for mobile obvious.

**What must the model do?** The team's requirements were these:

- The model had to produce clean React Native code reliably.
- It had to handle complex backend systems.
- It had to orchestrate projects spanning multiple files.
- It had to do all of this while maintaining consistency on mobile devices.

**Which capabilities met those needs?** The case study names four Claude capabilities that made it the choice for production-quality mobile development: code generation, multi-file reasoning, tool use, and agentic workflows.

**How did the alternatives compare?** Vibecode evaluated other leading AI models before settling. Brown's verdict was: "Claude has consistently been the best AI model that we've used. It's not really close. Claude has always been the best for us, and we use it as the default model within the Vibecode app. Without it, people wouldn't be able to build apps directly on their phone."